**Q: My callback sets a flag when the Zoom session is joined, and main() just sleeps until the flag flips. It hangs forever on Windows. Why?**

Your wait loop processes no Windows messages, so the callback that would set the flag never fires. The Zoom plugin for Claude lists this pattern as a common mistake with the Zoom Video SDK:

```cpp
sdk->joinSession(context);

while (!g_joined) {
    Sleep(100);  // No message processing!
}
```

The SDK posts events to the thread's message queue, and `Sleep` does nothing to retrieve them. The plugin's working example keeps the `while (!g_joined)` condition but processes messages inside it:

```cpp
while (!g_joined) {
    MSG msg;
    while (PeekMessage(&msg, NULL, 0, 0, PM_REMOVE)) {
        TranslateMessage(&msg);
        DispatchMessage(&msg);
    }
    Sleep(10);
}
```